Sven, a freelance developer, notices that a friend has a permission option called Auto in Claude Code on her phone and he doesn't. She offers a shortcut: a link that names her model, which supports Auto mode, so that his session gets the option too.

The shortcut won't work. The Claude mobile app doesn't let a `https://claude.ai/code/new` link give anyone access to Auto mode. The link's `model` parameter normally picks the model for the new session, but when the linked model supports Auto mode and the person's default model doesn't, the app ignores the parameter. Sven's session would therefore stay on his own default model. The link's `mode` parameter offers no route either, because its values are `plan` and `code`.